A developer of a market research tool runs a multiagent session with several threads at work. Users want one button that halts everything and another that halts only the thread that has wandered off topic.

Both buttons map to the `user.interrupt` event of Managed Agents sessions in the Claude API (beta). This event pauses agent execution and returns control to the user. Its optional `session_thread_id` field decides the reach:

- Absent in a multiagent session: every non-archived thread is interrupted.
- Absent in a single-agent session: the primary thread alone is interrupted.
- Present: only the named thread is interrupted.

So the "halt everything" button omits `session_thread_id`, and the narrower button sets it to the stray thread's id. Forgetting the field stops all non-archived threads. Past interrupts are visible through the List Events endpoint:

```
GET /v1/sessions/{session_id}/events?types[]=user.interrupt
```